A maintainer wants to split a sprawling notifications module into smaller pieces, but he is uneasy about an AI agent rearranging many files before he knows what it intends to do.

Claude Code's plan mode fits here: asking for it lets him review the approach first. Anthropic's Claude Code communications kit gives this template for a safe refactor:

```
refactor [module] to [goal] — use plan mode so I can review first
```

Filled in, it might read "refactor notifications to separate email from SMS sending — use plan mode so I can review first." The prompt names the target, states the goal and requests the review step in one line. The kit also lists starting in plan mode as a habit for any task that touches multiple files.